**Where to put the reviewer's service directory**

A clean checkout or a branch switch can delete files stored inside a repository, and a review agent may read whatever it finds there. For both reasons, the Claude Cookbook's Python Claude Agent SDK reviewer, `scheduled_review.py`, needs its service directory (the folder holding the script and its `.last_review_session` session file) outside the repository being reviewed. Nesting in either direction is rejected at startup. A service directory placed within the repository produces a usage line with `reason=service-directory-inside-repository`, and a repository placed within the service directory produces one with `reason=repository-inside-service-directory`.